Anthropic's On-Call Kit (GitHub repository anthropics/oncall-kit) is a reference implementation that puts Claude in a team's incident channel. The first time Claude opens a session in a fresh clone of the kit, meaning one that has no `STACK.md` file yet, it introduces itself, lays out the five setup phases and offers to start. The kit has no install-time triggers by design, so nothing runs, probes or connects without the user's explicit yes.